A logistics startup whose dispatch assistant calls several Claude models wants a chart with one bar per model per day, to spot the morning when consumption jumped. The usage endpoint of the Usage and Cost Analytics API supplies that data, given a credential for it (individual accounts have none):

```
GET /v1/organizations/analytics/usage
  group_by[]=model
  time_bucket_width=1d
  starting_at=<a UTC midnight>
  ending_at=<a later UTC midnight>
  limit=1000
```

`group_by[]=model` separates the models, and `time_bucket_width=1d` splits the range into days. Both `starting_at` and `ending_at` fall on UTC midnights, not the dispatch office's local midnight. When the team later wants only a summary table, it can omit `time_bucket_width`, and the response has one row per model over the whole range. The report covers the entire organization, so it may include traffic beyond the dispatch assistant.